**Dreams are only a research preview. Surely those fall outside CMEK?**

They're inside it. Dreams, a research preview in Claude Managed Agents (beta), are named explicitly among the data that your customer-managed encryption key (CMEK) encrypts on Claude Platform. Memory stores (beta) are named too, and the coverage extends to the memories they hold and to the memory versions. Your caution is reasonable in general: beta and research preview features that Anthropic doesn't list for CMEK might not be covered. What settles the matter here is the explicit listing, and both dreams and memory stores have it.